If `$485M` is set in 14pt navy bold inside a sentence, then `$512M` should be 14pt navy bold inside that same sentence. The example comes from deck-refresh, the pitch-agent plugin's skill for updating figures in an existing presentation, and it illustrates the standard of minimal edits. A table update touches one cell, and nothing gets restyled along the way. Anthropic's skill regards the deck's existing style as correct by definition and tells Claude, "you're a surgeon, not a renovator."